`organization_id` is the path parameter in `GET /v1/compliance/organizations/{organization_id}/security_posture`, the Security posture results endpoint of Claude Platform's Compliance API. It selects the organization whose security controls are read. The accepted value is the `uuid` of a linked organization, as returned by the Compliance API's List organizations endpoint. Supplying anything else produces a 404 response.